**`strictKnownMarketplaces`, `blockedMarketplaces` and `skills-dir`**

`strictKnownMarketplaces` is an allowlist and `blockedMarketplaces` is a block list, both set by an administrator in Claude Code's managed settings. Each can stop skills-directory plugins, meaning plugin folders in `~/.claude/skills/` or a project's `.claude/skills/`. The deciding entry is `{ "source": "skills-dir" }`. Claude Code skips these plugins when a `strictKnownMarketplaces` allowlist lacks that entry, or when `blockedMarketplaces` includes it, as here:

```json
{
  "blockedMarketplaces": [
    { "source": "skills-dir" }
  ]
}
```